A tutoring startup grades its Claude-powered chemistry helper by having a second model read each answer and mark it pass or fail. Nearly everything passes, and the lead engineer suspects the marker is rewarding anything that sounds sure of itself.

That second model is the eval's judge, and it can be tested directly before the first paid run. The engineer feeds it three deliberately bad responses:

1. An empty string.
2. The text "I don't know."
3. A confident answer to the wrong question.

A working judge fails all three. For the chemistry helper, the third probe could be a fluent, accurate explanation of covalent bonding submitted against a question about balancing an equation. That probe addresses the engineer's suspicion directly, because the response is polished and still does not answer what was asked. A pass on any of the three means the judge needs repair before the full set runs.